**I assumed `jobChangeDate` in Common Room is the day the system spotted the job change. Is that right?**

No. According to the watchlist skill in the partner-built Common Room plugin (anthropics/knowledge-work-plugins), `jobChangeDate` is the month the contact's new role started, not the time the move was detected. Detection often comes weeks or months after the role began. That lag explains why the skill's job-change query, which filters on `memberJobChangedAt`, looks back 90 days even though the default window for the watchlist as a whole is the last 7 days. A champion whose role started two months ago can therefore show up in this week's results.